**Top-level response fields of List organizations**

The response of `GET /v1/compliance/organizations`, in the Claude API's Compliance API, has three top-level fields. `data` is the array of organization objects. `has_more` is a boolean that says whether more records exist beyond the current result set. `next_page` is an optional string or null, and it holds the token for retrieving the next page.

```json
{
  "data": [
    {
      "created_at": "2025-03-12T18:22:41.123456+00:00",
      "name": "Acme Corp",
      "uuid": "a1b2c3d4-e5f6-4789-a012-3456789abcde",
      "organization_type": "claude_enterprise"
    }
  ],
  "has_more": true,
  "next_page": "cGFnZV90b2tlbl9leGFtcGxlXzE3MzQ1Njc4OTA="
}
```